A senior counsel reviewing SaaS subscription terms sees a suggested playbook change that he thinks is wrong, and another that he wants to discuss with his general counsel next week. He asks whether saying no, or not yet, will alter the team's rules or vanish without a record.

With the `review-proposals` skill in Anthropic's Commercial Counsel plugin (`commercial-legal`, in the anthropics/claude-for-legal repository), neither happens. Each proposal from the playbook-monitor agent comes with four options: Accept, Reject, Edit and Defer. For Reject or Defer, the skill tells Claude to log the decision and not to modify the practice profile, the file at `~/.claude/plugins/config/claude-for-legal/commercial-legal/CLAUDE.md` that holds the team's playbook. He chooses Reject for the first proposal and Defer for the second. Both decisions are logged and the profile stays as it was.